How far can a chargeback rely on the cost code beside each row of a Claude Enterprise report? It's only as accurate as the selections behind it, because Claude does no check that work fits the project it was done in or the tag on that project. People decide both. This is what self-reported means for projects and project tags in the Usage and Cost Analytics API's beta reports by project and project tag.